**I suspect that our Claude eval dataset has duplicates and some truncated rows. What should a script report to catch that sort of thing?**

That's tier 1 of a case-set audit: a short script that loads every case. Have it report:

- the exact-duplicate and near-duplicate rate
- label or category balance
- prompt-length and expected-answer-length distributions
- schema validity and missing-field counts
- obviously malformed rows

These checks are cheap and exhaustive, since they touch every case. They catch skew, duplicates, truncation and broken rows regardless of set size, so the script is worth writing for 50 cases or for 5,000. Whether an individual case is ambiguous or has a wrong reference answer is a question for the later tiers, which are a close read of a sample and a per-case LLM auditor.